Archived sessions linger as open work in a moving company's internal tracker, and deleted ones never get flagged. The tracker learns about Claude Enterprise cloud sessions only by asking which ones changed recently.

On the Compliance API remote session list (`GET /v1/compliance/apps/sessions/remote`), `updated_at` records the latest transcript activity. A status change does not advance it, and neither does a deletion, so a poll with `order_by=updated_at` reports neither. Such a poll can also miss a tag change. In rare cases the activity time is recorded late or never, and the poll skips that activity without any error.

The remedy is a second, occasional job that lists every session in the default `created_at` order. Deleted sessions are never returned there. Fetching a transcript from `GET /v1/compliance/apps/sessions/remote/{session_id}/messages` does not depend on the recorded activity time.